Tracing a conversion funnel from the impression through to the purchase is one analytics task that Adspirer Social Ads performs for paid social campaigns. Comparing results across platforms is another. For that, the agent, which is listed in the Claude marketplace and works with Meta Ads and TikTok Ads, reports spend, frequency, CTR, CPC, CPM, CPA and ROAS.